**Q: We have nothing written down about how we review launches. Someone told me the product-legal setup can turn my interview answers into a document I could give a new hire. True?**

That's right, and it applies to your case. The cold-start-interview skill in the product-legal plugin of Anthropic's claude-for-legal repository tells Claude to make this offer at the end of Part 2, the review-process part, if you did not upload a framework or past reviews. Claude offers to write up a standalone launch review framework from the content it just captured: your categories, your risk calibration (what blocks a launch at your company and what doesn't) and your house format. The write-up is meant as something you can share, maintain, circulate or hand to a new hire.